Locating where something in a codebase is defined, listing the places that reference it, and surfacing type errors and warnings are all code intelligence tasks. Claude Code gets this information from language servers. The built-in tool that Claude calls for all three of these jobs is named `LSP`.